**How a Monitoring Visit Runs Under the Clinical-Trial-Protocol Skill**

These steps follow the guidance that the clinical-trial-protocol skill, in Anthropic's anthropics/life-sciences repository, gives for protocol Sections 10.7 and 10.9. The numbering is for convenience.

1. Review the regulatory documents: institutional review board (IRB) approval, informed consent forms (ICFs), the principal investigator's CV, training documentation and the delegation log.
2. Review the consent process, and verify signed consents and eligibility for a sample of participants.
3. Perform source data verification (SDV), which means comparing data in the electronic case report form (eCRF) to source documents for accuracy, completeness and consistency. The primary endpoint, serious adverse events (SAEs), eligibility and informed consent are key data points and get 100% SDV. Other data points get targeted SDV on a sample of participants.
4. Know what counts as a source document: an original record of clinical findings, observations or activities. Medical records, progress notes, lab reports, imaging reports, ECG printouts and device interrogation reports all qualify. Each must be contemporaneous, original, accurate and complete, and legible. It must also be attributable, meaning signed and dated by the person who performed or recorded the procedure, and traceable to the participant through the subject ID.
5. Confirm that SAEs were reported to the sponsor and the IRB within the required timeframes.
6. Check drug or device accountability records, identify protocol deviations, and review data completeness and quality.
7. Prepare a monitoring visit report after the visit and submit it to the sponsor. The site receives the findings and responds to any issues, and corrective actions are then followed up.